Server-side compaction, context editing, thinking clearing and text that the API injects have one thing in common on the Claude API: none of them breaks the preserved-thinking prefix check. That check decides whether the conversation before a replayed thinking block is unchanged, and its input is the request as the client sent it. Whatever the API adds or rewrites on its own side falls outside the comparison, so these features do not belong in a report of prefix breaks.